A member may delete a conversation in the new unified Claude experience and find that a task scheduled from it still runs. This is expected on Enterprise plans, because the organization's custom data retention setting reaches neither these tasks nor their runs. To halt them, an admin opens Organization settings and switches off the setting named Scheduled tasks.